Typing "chart this data," "draw this as a diagram," or "show me how this changes over time" to Claude on web or desktop is a direct way to ask for a visual inside the reply. An explicit request isn't always needed, since Claude judges from the question when a visual would be useful. Neither route involves enabling anything first. Both lead to custom visuals, the beta feature available in Claude chat and Cowork.